Whether a Claude Managed Agents session (beta, Claude API) had its context summarized can be read from the session's event list at `GET /v1/sessions/{session_id}/events`. This summarization is called context compaction, and the event that signals it has the type `agent.thread_context_compacted`. It tells a client that compaction happened and when, through an `id` and a `processed_at` timestamp. No other field accompanies `type`, so the summary itself is not part of the event.